# Two teams, two credential setups: a paired case study of MCP tunnels

MCP tunnels on Claude Platform, in research preview, connect a workspace to private Model Context Protocol (MCP) servers. The tunnel stack, meaning the components that run in your network, has to authenticate to the Tunnels API. These two teams chose differently.

**The logistics team** runs Kubernetes and has an inventory MCP server. Its administrator is permitted to manage federation rules, an OIDC issuer is registered, and a federation rule carries the `workspace:manage_tunnels` scope. Those three conditions make programmatic access available, and it is the recommended option. The team sets up Workload Identity Federation when creating the tunnel. From there the stack obtains short-lived API tokens by way of the team's identity provider, retrieves the tunnel token, and generates and registers a CA certificate with no manual steps.

**The tooling team** has one VM with Docker and Docker Compose, which is also a valid deployment target, and no registered OIDC issuer. Programmatic access is therefore unavailable, so the team uses manual authentication with static credentials. An engineer takes the tunnel token from the Claude Console, registers a CA there, and supplies a server certificate signed by that CA.

**Where the paths meet.** Either way, a CA certificate must be registered before anything flows, since Anthropic does not connect to a tunnel that lacks one. The logistics stack handles this automatically, whereas the tooling engineer must do it by hand.

The remaining prerequisites are the same for both teams: one or more MCP servers running privately, the required outbound connectivity, and a tunnel. A tunnel can be created in the Claude Console or through the API, and the Helm chart's setup hook can also create one at install time.